Keeping the web tools off in Claude Managed Agents takes an explicit step, because the prebuilt toolset turns on all eight of its tools when declared with only its type. The step is to add `{ "name": "web_fetch", "enabled": false }` and `{ "name": "web_search", "enabled": false }` to the toolset's `configs` array, flipping one to `true` only when a job requires it. Without those overrides, `{ "type": "agent_toolset_20260401" }` includes both web tools.